Forty messages into a garden-design consultation, the request body that a landscaping chatbot builds is mostly old text: the same system prompt, the same tool definitions and every earlier exchange about soil and shade. Only the last line is new.

Message threads, a beta feature of the Claude Messages API, let the developer stop re-sending the old part. A thread keeps the conversation on the server for a short time. The first request carries the full conversation, the system prompt and the tools, once. Every later request carries just the new messages and the `id` of the previous response, and the API rebuilds the conversation before it calls the model. What comes back is the usual message.

The developer adds the `thread` parameter and the `message-threads-2026-08-12` beta header. Threads expire, so the chatbot still keeps its own transcript.